`low` effort on Claude Opus 5.5 cost 62% less than `medium`, the model's default, on Anthropic's internal benchmark of 134 repository coding tasks on Claude Managed Agents. It also passed 9.1 percentage points fewer attempts. The 95% intervals are 59% to 64% for the saving and 5.0 to 13.3 points for the loss, bootstrapped over the 134 tasks with differences paired by task within each run. Anthropic added this comparison after the runs of October 21 to 23, 2026. In both settings the model worked alone, with no subagents.